The PubMed connector reaches Claude Code by way of a Claude account. First connect PubMed in Claude itself. Then sign in to Claude Code with that same Claude account, running `/login` if you need to switch accounts, and restart Claude Code. To confirm the result, run `/mcp` and look for the connector in the claude.ai section of the list. When it isn't shown, select "Show unused connectors" at the end of that section.